When the Claude API returns an assistant turn from a current Claude model, store it whole and send it back in the same form on the next request. Thinking blocks, which hold Claude's thinking, belong in that turn and should be neither removed nor altered. A conversation built this way only grows at the end. Developers migrating from earlier Claude generations should adopt this pattern, called keeping history append-only.